A validly signed workload authorization grant from Claude Managed Agents (beta, by request) doesn't settle what an agent may reach. Your authorization server still has to ask whether the customer is permitted to use the target MCP server, which the request names in its `resource` parameter. It must also ask whether the agent may hold the requested permissions. Those arrive in `scope`, and your default scope is what gets evaluated when the request omits that parameter.